# A conversation about missed clicks on Claude Opus 4.6

Two engineers are reviewing an agent that fills in a desktop spreadsheet through Claude's computer use tool. It runs Claude Opus 4.6 with `computer_20251124`, the beta version that this model requires, on a 4K monitor.

**Ines:** It gets close to the small checkbox and misses by a little. Should we change models?

**Tomas:** Look at the images first. A near miss usually means the target is tiny, the 4K capture lost detail when we shrank it, or we distorted the aspect ratio. We can keep the proportions, capture at lower DPI, or crop to the region that matters. Enabling and implementing zoom lets Claude inspect that region at full resolution.

**Ines:** When I shrank the screenshots much further, accuracy dropped everywhere.

**Tomas:** Consistently poor accuracy points to a resolution that is too low. Start from 1280x720 as a baseline.

**Ines:** One failure is different. It clicked a toolbar icon that wasn't the one I meant.

**Tomas:** A completely wrong element usually comes from an ambiguous instruction or similar-looking elements nearby. Say where the thing is, along the lines of "the blue Submit button in the bottom-right", and cut the task into smaller steps.

**Ines:** Does the model matter at all?

**Tomas:** It does. Among the models on `computer_20251124`, Claude Sonnet 4.6 is more mechanically precise at clicking than Claude Opus 4.6, and it holds up better when screenshots need heavy downscaling, as ours do. Claude Opus 4.7 narrows that gap. Its click precision is about level with Sonnet 4.6, and its higher resolution limit means we would shrink the captures less.